**Q: Which Claude model was behind Shopify's Sidekick?**

Claude Sonnet 4.5, at the time of Anthropic's case study on Shopify. Sidekick is the AI-enabled commerce assistant that Shopify built for its merchants, and it uses Claude on Google Cloud. The case study says that Sidekick used Claude Sonnet 4.5 to orchestrate complex reasoning chains that would typically require technical expertise. Analytics is one example: Andrew McNamara, Shopify's Vice-President & Head of Machine Learning, described Sidekick looking up products, writing analytics queries and then using that information to write a better query. The case study also mentions that Sidekick continuously improves through rapid model updates, so the model named reflects that point in time.